Most claude.ai chats at a game studio are short, but the narrative team keeps a few running for months. The studio's export script handles the short ones well and struggles with the giant ones, because each arrives as a single response.

That is the default of the Compliance API's Get chat messages endpoint: without `limit`, it sends every message of the chat at once. For very long chats, page with `limit`, `after_id` or `before_id`:

```bash
curl --fail-with-body -sS -G \
  "https://api.anthropic.com/v1/compliance/apps/chats/$CHAT_ID/messages" \
  -H "x-api-key: $ANTHROPIC_COMPLIANCE_ACCESS_KEY" \
  -H "anthropic-version: 2026-10-21" \
  --data-urlencode "limit=100" \
  --data-urlencode "after_id=$LAST_ID"
```

Leave `after_id` off the first request. Each response carries the cursor fields `has_more`, `first_id` and `last_id`; while `has_more` is true, send `last_id` back as `after_id`.

The endpoint is limited to Claude Enterprise organizations and takes a Compliance Access Key holding `read:compliance_user_data`.